HTTP 500 on the Claude API carries the error type `api_error`, and its common cause is an Anthropic service issue. The error is retryable, which means a client is allowed to repeat the call. Do not confuse it with 529 `overloaded_error`: that status is also retryable, but it specifically signals that the API is temporarily overloaded.